A mobile developer is shown a tidy list of build files about to be deleted. She is ready to approve, but the command displayed above the list looks cut short, and she remembers asking Claude to discard her uncommitted changes too.

Her caution fits how the Blast Radius mod for Claude Code works. It measures only the first risky part of a command line. Take a line such as this:

```bash
rm -rf build && git reset --hard
```

The report covers the files that `rm -rf build` would delete and says nothing of what the reset would discard. The pane also shows the command on one line, cut off if it's long. Pressing Proceed still runs the whole line as written, unmeasured parts included. If she can't tell what the rest does, pressing `2` for Cancel refuses the command.